**How does a request opt in to early functionality?**

Early access on Claude Platform comes from naming the wanted feature on the request. Background compaction shows the pattern: this Messages API feature, which builds a summary while the chat carries on, is not yet part of the standard API, so a Python SDK call to `client.beta.messages.create` passes:

```python
betas=["compact-2026-09-04"]
```

Values like this one, which unlock experimental features and new model capabilities before standard release, are called beta headers.